**`APITimeoutError` (Anthropic Python SDK)**

`APITimeoutError` is the exception that the Anthropic Python SDK raises when a Claude API request times out. For a non-streaming request, the default time limit is 10 minutes. Timeouts count among the errors that the SDK retries automatically, so with default settings a request that times out is retried twice.